**Q: Python SDK, Claude PDF batch. What's the call and what goes in each item?**

Call `client.messages.batches.create` from the Message Batches API and pass a `requests` list. Every entry has two keys: a `custom_id` string that labels it, and a `params` object containing the regular Messages API fields `model`, `max_tokens` and `messages`.

```python
import anthropic
import base64

with open("document.pdf", "rb") as f:
    pdf_data = base64.standard_b64encode(f.read()).decode("utf-8")

client = anthropic.Anthropic()
message_batch = client.messages.batches.create(
    requests=[
        {
            "custom_id": "my-first-request",
            "params": {
                "model": "claude-opus-5-6",
                "max_tokens": 1024,
                "messages": [
                    {
                        "role": "user",
                        "content": [
                            {
                                "type": "document",
                                "source": {
                                    "type": "base64",
                                    "media_type": "application/pdf",
                                    "data": pdf_data,
                                },
                            },
                            {"type": "text", "text": "Extract 5 key insights from this document."},
                        ],
                    }
                ],
            },
        },
    ]
)

print(message_batch)
```

To process another PDF in the same batch, append a second entry with its own `custom_id`.